**Two status line problems that leave no log trace**

A status line program that prints nothing leaves the space above the message box empty in Claude Desktop on third-party (3P), and the app doesn't record that outcome. The same silence follows when the key that turns the feature on never arrived at the app. The next steps are a restart of Claude Desktop and a check of which configuration source is in effect. Both cases look alike in `main.log`: a search for `sessionStatusLine` finds no entry.